**Q: How do I deny Claude Tag a token, and will the person in Slack see my explanation if I put it in `error_description`?**

To refuse the JWT bearer grant that Claude Tag sends to your connected authorization server, return a standard OAuth 2.0 error response, such as status `400` with this body:

```json
{"error": "invalid_grant"}
```

Any non-`2xx` status counts as a refusal.

Nobody will see your explanation. Claude reads only the `error` code and never shows `error_description` to anyone, so log the reason for each refusal on your own server. When a grant is refused, the agent's request fails with an error.